**Reference card: reading spend limit increase requests**

Members of a Claude Enterprise organization ask for a higher cap by clicking **Request more usage** in claude.ai, which creates a spend limit increase request. The Spend Limits API, which is not available to Claude Console organizations, has two endpoints for reading these requests. Each needs an Enterprise Admin API key with the `read:spend_limits` scope.

| Goal | Endpoint | Python SDK method |
| --- | --- | --- |
| Many requests | `GET /v1/organizations/spend_limit_increase_requests` | `increase_requests.list` |
| One request by ID | `GET /v1/organizations/spend_limit_increase_requests/{id}` | `increase_requests.retrieve` |

```python
client = anthropic.Anthropic()
increase_requests = client.beta.organization.spend_limits.increase_requests

for increase_request in increase_requests.list(status=["pending"], limit=50):
    print(f"{increase_request.id}: {increase_request.status}")

one = increase_requests.retrieve("slir_01AbCdEfGhIjKlMnOpQrSt")
```

**Iteration.** The result of `list` goes straight into a `for` loop.

**Order.** The most recent request comes first.

**Filters.** `status[]` takes `pending`, `approved`, or `denied`, and `actor_ids[]` restricts the list to particular requesters. In a raw URL, the bracketed name is repeated for each value, as in `status[]=approved&status[]=denied`.

**Missing rows.** A request drops out of the list once the person who made it is no longer a member of the organization.

**Decision context.** A pending request normally carries a live `spend_summary` that holds the requester's current effective spend limit (the cap that applies right now) and period-to-date spend. That is usually enough to decide without another call. The field might be `null` when the summary could not be computed, so code has to allow for that case.